A backend developer at a logistics firm has been told that her team will reach its AI coding tool through the company's Google Cloud account. She has never set it up that way, and she would like to watch someone do it before trying herself.

Anthropic's claude.com site lists a technical webinar for this, titled "Ship Code Faster with Claude Code on Vertex AI." It is available on demand. The session walks through Claude Code's capabilities and how to set it up on Vertex AI, which is part of Google Cloud. Live demonstrations show Claude Code handling real coding tasks end to end, so she can see the whole process. The webinar also answers some of the top developer community questions about building with Claude on Vertex AI. Its featured speakers are Ivan Nardini of Google Cloud and Roy Arsan of Anthropic.